Dana is writing a migration ticket for a recipe site's content-tagging agent, whose commands are moving from Anthropic's containers to the site's servers. Under "things to recreate" she has listed nearly everything, and the list can shrink.

In Claude Managed Agents (beta), this is a switch from a cloud environment to a self-hosted sandbox. These items carry over:

- The agent definition
- The credentials her application uses: an API key, AWS credentials, or Google Cloud credentials
- Skills
- MCP servers
- Memory stores

The last item depends on the platform. On Claude Platform on AWS and Claude Models on Google Cloud (Anthropic managed), memory stores don't carry over, since only cloud environment sessions can use them there. Dana's site uses the Claude API, so all five items come off her list.